A data analyst at a training company will load finished transcripts into a reporting pipeline, and she asks the developer where the results of a bulk transcription end up and who controls their arrangement. In the Zoom AI Services Scribe API, the submitter decides this through the `output` object, a required top-level field of `POST /aiservices/scribe/jobs`.

The Scribe API reference in the Zoom plugin for Claude lists these subfields for `output`:

```
destination
uri
layout
auth.aws.*
```

The `layout` takes one of three values: `SINGLE`, `PREFIX` or `ADJACENT`. These differ from the values of the `mode` field in the job's `input` object, which are `SINGLE`, `PREFIX` and `MANIFEST`, so the developer takes care not to mix them up. The `output` object also has its own AWS credentials under `auth.aws.*`, listed separately from those in `input`.